**Need an allowlist of vision-capable Claude model IDs**

*My router should send image requests only to models that support them. Full list, grouped by family, please.*

These 20 model IDs support Claude vision, the stable feature for sending images to Claude:

- **Opus:** `claude-opus-5-6`, `claude-opus-5-5`, `claude-opus-5`, `claude-opus-4-8`, `claude-opus-4-7`, `claude-opus-4-6`, `claude-opus-4-5-20251101`
- **Sonnet:** `claude-sonnet-5-6`, `claude-sonnet-5-5`, `claude-sonnet-5`, `claude-sonnet-4-6`
- **Haiku:** `claude-haiku-5-5`, `claude-haiku-4-5-20251001`
- **Fable:** `claude-fable-5-2`, `claude-fable-5-1`, `claude-fable-5`
- **Mythos:** `claude-mythos-5-2`, `claude-mythos-5-1`, `claude-mythos-5`, `claude-mythos-preview`

Copy the strings exactly, since two of them end in a date suffix: `claude-opus-4-5-20251101` and `claude-haiku-4-5-20251001`. Your router should also consider the platform, because Amazon Bedrock and Claude Models on Google Cloud (Google managed) accept only base64 image sources.